**Standalone Claude Design: projects, chats, comments, and links**

Standalone Claude Design, at claude.ai/design, stays open until December 14 under Anthropic's October 8, 2026 announcement. Projects there need no action yet and keep working until the site closes. Chats with Claude and comments on projects stay in the standalone version and won't be available after it closes, so Anthropic advises saving them. Public links to standalone projects stop working at that point too.